A batch of test prompts sent to Claude with the OpenAI SDK may run up against rate limits, and the script can pace itself from the headers. Through the Claude API's OpenAI SDK compatibility layer, what is left is reported in `x-ratelimit-remaining-requests` and `x-ratelimit-remaining-tokens`, and the reset values are in `x-ratelimit-reset-requests` and `x-ratelimit-reset-tokens`. The layer fully supports those four, along with `retry-after` for retries and `authorization` for authentication.